Is a research question motivated by biological curiosity, or merely by what the researcher is technically able to do? Anthropic's Bio-Research plugin poses that self-check to catch scientists whose mastery of a single system or technique keeps them from asking biologically important questions. As illustration, it prefers "How do signaling pathways and cytoskeleton coordinate to control wing development?" over the weaker "What is the role of p190 RhoGAP in wing development?" The plugin's scientific-problem-selection skill names this pitfall "The Truffle Hound."